# Briefing: What Zoom RTMS AI Examples Open, and What They Close

In the `@zoom/rtms` examples of the Zoom plugin (anthropics/knowledge-work-plugins), a client receives audio buffers through `client.onAudioData` and transcript data through `client.onTranscriptData`, each called with `(buffer, timestamp, metadata)`. Cleanup belongs in `client.onLeave`. Three examples show different cases.

**AssemblyAI holds a live connection.** The example builds `aai` with `new AssemblyAI({ apiKey: process.env.ASSEMBLYAI_API_KEY })` from the `assemblyai` package, creates a transcriber with `aai.realtime.createService({ sampleRate: 16000 })` and calls `transcriber.connect()`. Audio goes out through `transcriber.sendAudio(buffer)`, and text arrives as `transcript.text` in the `transcriber.on("transcript", ...)` handler. On leaving, the transcriber is closed:

```javascript
client.onLeave(() => {
  transcriber.close();
});
```

**OpenAI summarization holds a timer.** Its `onLeave` handler stops the recurring summary with `clearInterval(summaryInterval)` and then does one last piece of work. It asks `gpt-4` for a closing summary of key topics discussed, decisions made, action items with owners, and follow-up items.

**Local Whisper holds a buffer.** This example uses `new Whisper("base.en")` from `whisper-node` and transcribes in batches, with `BUFFER_SIZE = 16000 * 10` (commented as 10 seconds at 16kHz) as the threshold:

```javascript
client.onAudioData(async (buffer, timestamp, metadata) => {
  audioBuffer = Buffer.concat([audioBuffer, buffer]);
  if (audioBuffer.length >= BUFFER_SIZE) {
    const transcript = await whisper.transcribe(audioBuffer);
    console.log(`[Whisper]: ${transcript}`);
    audioBuffer = Buffer.alloc(0);
  }
});
```

The buffer is reset inside the audio callback after each transcription, and the Whisper example registers no `onLeave` handler.